A bucket that starts failing Anthropic's daily check right after someone edits its settings may have gained S3 Object Lock or a new lifecycle rule that expires or archives objects. For Amazon S3 customer-owned storage in the Enterprise Frontier Safeguards (EFS) beta, both changes cause that failure, and they cause **Test setup** to fail as well. When the bucket's lifecycle rules need to change, do it only through the `ReviewExpiryDays` setting.